A developer deploys a C# invoice-sorting service that authenticates to Claude with an API key. They put the workspace id in the container's environment as `ANTHROPIC_WORKSPACE_ID`, then inspect outgoing traffic and find no workspace header on any request.

This is how the Claude C# SDK behaves: with an API key, setting `ANTHROPIC_WORKSPACE_ID` sends no header. To get the `anthropic-workspace-id` header onto requests, the service can add it explicitly through `ClientOptions.ExtraHeaders`, which sends the listed headers on every request from that client.

```csharp
using System.Collections.Generic;
using Anthropic;
using Anthropic.Core;

AnthropicClient client = new(new ClientOptions
{
    ExtraHeaders = new Dictionary<string, string> { ["anthropic-workspace-id"] = "wrkspc_..." },
});
```

With the real id in place of `wrkspc_...`, the invoice service's calls carry the header. If a client already exists, `WithOptions` can set `ExtraHeaders` on a copy of it instead.